Eve defaults to 1M context "because plaintiff attorneys' hardest problems demand it," the company said in Anthropic's announcement of 1M context for Claude Opus 4.6 and Sonnet 4.6. Its examples included cross-referencing a 400-page deposition transcript. A second legal customer quoted there said an in-house lawyer can bring five turns of a 100-page partnership agreement into one session and see the full arc of a negotiation.